**The lifetime agent limit of a workflow**

The agent limit for a workflow in Claude Managed Agents (beta) caps how many agents that agent-written program can start across its run's entire life: 1,000. A request beyond that isn't queued. The server starts no further agent, and the run ends with `thread_limit_error`. The limit counts agents started, which can differ from threads. Because the server may rerun a failed agent on a new thread, a run can end up with over 1,000 threads.